**Generate environment key (Claude Console button)**

**Generate environment key** is the Claude Console button that issues the `sk-ant-oat01-...` key a worker uses to authenticate to its queue in a Claude Managed Agents self-hosted environment (beta). No API call creates this key, and it does not work when Managed Agents is used through a cloud platform. The environment itself can come from the Console's Environments page (**Self-hosted** under **Hosting**) or from Python:

```python
client = anthropic.Anthropic()

environment = client.beta.environments.create(
    name="self-hosted", config={"type": "self_hosted"}
)
print(environment.id)
```